# The ListenersManager class in the email-agent demo

The email-agent demo in Anthropic's claude-agent-sdk-demos repository uses listeners: TypeScript scripts that react to events such as an arriving email. Each listener exports a `config` object and an async `handler` function. The class that manages them is `ListenersManager`, defined in `ccsdk/listeners-manager.ts`. It has three jobs: loading listener scripts, building the context object that a handler works with, and running handlers when events occur.

Scripts come from `join(process.cwd(), "agent/custom_scripts/listeners")`, and the loaded ones are held in a `Map` whose keys are the listeners' `id` values.

## Construction

```typescript
const manager = new ListenersManager(emailApi, notificationCallback);
```

The first argument is an injected EmailAPI instance. The second, a notification callback, is optional. Without it, any `context.notify()` call made by a listener does nothing.

## The context

Handlers act on mail through a `ListenerContext`. It provides `notify`, `archiveEmail`, `starEmail`, `unstarEmail`, `markAsRead`, `markAsUnread`, `addLabel(emailId, label)`, `removeLabel(emailId, label)` and `callAgent`. Each email method accepts an email ID and passes the call to the identically named method on the injected EmailAPI, so `context.starEmail(id)` becomes `emailApi.starEmail(id)`.

## Dispatching an event

```typescript
await manager.checkEvent("email_received", email);
```

`checkEvent(event, data)` walks through the loaded listeners and ignores those whose `config.event` differs from the event type. For every match it creates a new context and awaits `listener.handler(data, context)`, so matching listeners run in sequence rather than in parallel. When a handler throws, the error is caught and logged. The remaining listeners still execute, and the email sync continues.